While listing everything that can set rules for Claude Code at her engineering firm, Hana counts three places: the company's gateway, device management, and a local settings file. A colleague asks whether an app that runs Claude Code inside itself can set rules as well.

It can. An embedding host, meaning an application that runs Claude Code within it, such as Claude Desktop, can supply policy through the SDK `managedSettings` option. This source sits alongside policies from the Claude apps gateway, MDM-delivered policy and `managed-settings.json`, and it has its own rule for when Claude Code applies it.

Hana adds it to her list as a fourth source. If she wants to limit what host-supplied policy can do, the `allowManaged*Only` locks are the administrator's way to restrict it.